**Q: I cloned someone else's repo and plan to run `claude -p` in it. I never trusted the folder, so its skills can't pre-approve anything, right?**

They can. Claude Code applies a project skill's `allowed-tools` field, which lets Claude use the listed tools without asking you, even in a `-p` run in a folder you've never trusted. Since the skill's author writes that field, a skill can grant itself broad tool access.

Before running Claude Code in the repository, open the skills checked into it and review each one's `allowed-tools`. At the organization level, the managed setting `allowManagedPermissionRulesOnly` withholds the field from repository skills; for project and personal skills, that requires Claude Code v2.1.282 or later.